**One script that must know why it was called**

Mei, a build engineer, wants her notification script to run when Claude Code stops, without her watching the terminal. She also wants a different message when only a subagent stopped, and her script sometimes hangs.

Hooks, which are commands Claude Code runs when an event fires, cover this. Claude Code 1.0.38 released them on June 30, 2025. Version 1.0.41 (July 3, 2025) brought three changes that matter to Mei:

- It split Stop hook triggering into two events, `Stop` and `SubagentStop`.
- It added `hook_event_name` to the hook input.
- It enabled an optional timeout for each hook command.

On 1.0.41, she can attach the same script to both events, read `hook_event_name` to choose the message, and configure a timeout on the command that hangs.